No finished memory store is available at the moment a memory-curation request in Claude Managed Agents returns, because the work happens asynchronously. What the caller gets is a record marked `"pending"`, with an empty `outputs` list and null in four fields: `session_id`, `ended_at`, `archived_at` and `error`. An ID prefix of `drm_` and `type: "dream"` identify that record as a dream, a research preview feature of the Claude API. Given a `dream` returned by `client.beta.dreams.create()` in Python:

```python
print(dream.id)      # drm_01...
print(dream.status)  # pending
```